**Who answers questions about the tax treatment of JCT on Anthropic services?**

*Our team in Japan gets Anthropic invoices with consumption tax on them, and I'm not sure how we should treat it in our books. Who is the right person to ask?*

Ask your own company's tax officer or accountant. They are the contact for questions about the treatment of Japanese consumption tax (JCT) on Anthropic services. A few facts are useful to bring to that conversation. Anthropic levies JCT at 10% on services provided to Japanese customers, effective April 1, 2026. Anthropic is registered as a qualified invoice issuing business under number T7700150134388. The JCT amount is shown in Japanese Yen (JPY) on the Tax Qualified Invoice (TQI).